**Q: Hoping to drive the browser use toolset from a script running in Claude's code execution sandbox. Which setting in the Claude API allows that?**

The relevant setting is `allowed_callers`, but it can't do that for this toolset. `allowed_callers` is an array on a tool definition that restricts which callers can call the tool. It is used for programmatic tool calling, where code inside the sandbox invokes tools.

On `browser_toolset_20260801` and `computer_toolset_20260801`, the only accepted value is `["direct"]`, meaning the model calls members itself. Listing a code execution caller there gets an `invalid_request_error`.

The property is available on all other tools apart from `mcp_toolset` and the wait tool (`wait_20261101`). A user-defined tool can list a code execution caller as long as it doesn't also set `strict: true`.